# Approval, Link, Access Level: How an Anthropic Program Reaches a Cloud Account

Some of Anthropic's programs give approved organizations more access, and the Cyber Verification Program is one of them. Approval goes to an organization, while a team may call Claude from an AWS account that Anthropic cannot recognize as that organization's. Getting the program to apply there depends on separate conditions.

**Approval.** The organization needs approval for each program. Linking an account grants none.

**A link.** A linked cloud account is an AWS account, Google Cloud project, or Azure subscription that the organization has proved it administers. It is the tool for anyone who uses Claude through AWS, Google Cloud, or Microsoft Azure and wants a program to apply there. Two cases follow another route: a product through which your own customers use Claude in Microsoft Foundry, and Enterprise Frontier Safeguards (EFS) or zero data retention (ZDR) on Amazon Bedrock.

**A platform that offers the program.** No link makes a program work on a platform that doesn't offer it. The Claude Help Center lists the platforms that offer the Cyber Verification Program.

**Access levels.** The Cyber Verification Program has access levels that are switched on account by account, for linked AWS accounts and Google Cloud projects. After approval, the organization does this on the program's page in the Verification Portal, under **Access on linked accounts**. Billing details may be requested first, and the change can take some time to arrive at the account. With EFS, some platforms need different steps, which "Use the Cyber Verification Program with Enterprise Frontier Safeguards" covers and which should be read beforehand.